`api.wif.audience` in the MCP tunnel Helm chart's `values.yaml` (Claude Platform, research preview) sets the audience used for Workload Identity Federation. The chart defaults to `api.anthropic.com`, with no scheme, whereas the Claude Console's federation-rule form suggests `https://api.anthropic.com`. Authentication fails unless both match byte-for-byte. Either enter `api.anthropic.com` as the rule's audience or override the chart:

```yaml
api:
  wif:
    audience: "https://api.anthropic.com"
```